Mushroom foragers chat with a field-guide app that runs on `claude-opus-5-5`. When a question is declined, the app resends it to `claude-opus-4-8` and gets a reply, then switches straight back to the first model for the next message. The developer wonders whether that switch back is the intended pattern.

Anthropic's Claude Platform example "Retrying a refused request on another model" does something different. Once the application has retried the refused request on a second model, the conversation continues on that second model. In practice, the app stores the model per conversation and updates it after the retry. With the Python SDK:

```python
from anthropic import Anthropic

client = Anthropic()
conversation_model = "claude-opus-4-8"  # set after the retry

response = client.beta.messages.create(
    model=conversation_model,
    max_tokens=1024,
    messages=[{"role": "user", "content": "Which features identify this species?"}],
)
print("Served by", response.model)
```

In the real app, `messages` holds the forager's conversation, and `response.model` shows which model served the turn.